Nadia, a postdoc in ecology, came back from a field season and looked for the desktop program she had used for statistics and literature searches. It was the standalone Claude Science desktop app, and that app has closed. Claude Science has moved into Claude itself.

In its current form, Claude Science is a set of plugins and interactive viewers inside Claude. Nadia uses it in a chat to analyze data, search the literature, and explore her results, so she no longer needs a separate application for those tasks.

Because she used the old app, she can bring her earlier work along. She goes to claude.ai/move-claude-science, the page where former users of the desktop app add their work to Claude. A migration FAQ is also available for people who used the app before.